**Why organization settings are missing from a Claude Code session on an API key**

An admin configures settings for Claude Code in a claude.ai Team or Enterprise organization, then finds that one developer's session doesn't receive them. The authentication method is worth checking. If that session uses an Anthropic Console API key, the result is expected, because configuration delivered as server-managed settings from a claude.ai organization never reaches a session authenticated with such a key.